**Briefing: drafts that claude-tag-oncall prepares for a person**

claude-tag-oncall is a plugin in Anthropic's claude-tag-plugins GitHub repository that supplies oncall skills for Claude Tag, meaning @Claude in Slack. After a one-time setup per team, it starts new incident channels with the team's context, separates signal from noise in alert feeds, investigates alerts and incidents and fixes them where possible, runs reported customer problems to closure, and carries out the rotation handoff by itself. Several of its outputs, however, are drafts that go to a person.

**Customer replies and fixes.** Ticket triage, which belongs to the `incident-investigate` skill, begins when a person reports a customer problem in the team's monitoring channel or wherever Claude is asked. Claude finds the root cause from that customer's own failing case and explains it plainly enough for the reporter to relay. The customer-facing reply and/or the fix is drafted for a person to review and send. Claude stays with the thread to closure, nudging it when it goes quiet and reporting back to the reporter once the fix is verified.

**Alert rule changes.** The alerts monitoring part of the same skill drafts fixes for bad alert rules for a person, on the condition that team policy allows it. A scheduled morning review of alerts that nobody answered is available as an option.

**Status updates for other audiences.** The `incident-sitrep` skill posts situation reports during a live incident, either in the thread on request or top-level on a sparse schedule, hourly or slower, until the incident is resolved. It draws facts only from the people in the channel and from Claude's own reads. The customer, exec and support versions are produced for a person to review and send.